ICD-10-CM diagnosis code sets change every October, which means a code memorized earlier can be stale by the time a claim is built. Confidence in a familiar code does not remove that risk. To guard against it, Claude is instructed to send every diagnosis through the ICD-10 Codes connector, a lookup tool carrying the current set, even when the code seems certain, and to prefer the connector's result to memory. This rule is Step 3 of the icd10-cm-skill, found in the healthcare plugin of the anthropics/healthcare repository.